# Review comments on a draft runbook entry about Claude Platform IP restrictions

A teammate drafted the entry below after enabling IP allowlisting, the beta feature that rejects covered requests from addresses outside an organization's trusted IP ranges.

```
1. The allowlist only affects Messages API calls made with API keys.
2. Managed Agents are now locked to our network.
3. Admin API scripts are unaffected.
4. Blocked calls show up as some kind of auth failure.
```

**Line 1 is too narrow.** In a Claude Platform organization, six groups of Claude API endpoints are covered: Messages, Message Batches, Token counting, Models, Files, and Skills. The check applies to API keys and to Workload Identity Federation tokens, the short-lived tokens used instead of keys. Access to the Claude Console UI is restricted as well.

**Line 2 is too broad.** The covered Claude Managed Agents endpoints are Agents, Sessions, Environments, Vaults, and Memory stores, again with either credential type. The list governs requests sent to those endpoints. It doesn't cover the agents themselves, and it has no effect on any networking in the Claude Managed Agents runtime. Please rewrite this line so that nobody reads it as a network restriction on running agents.

**Line 3 is wrong for our setup.** Our scripts use a key that covers only this organization. With such a key, both the Admin API and the Compliance API fall under the allowlist, so the hosts that run those scripts need listed addresses.

**Line 4 should be exact.** Give on-call staff something to search for. When the Messages API rejects an unlisted address, the status is 403, the error type is `permission_error`, and the message reads `Your IP address isn't in this organization's allowed range.`